Tomasz manages a two-truck moving business. Claude has shown him a short list of emails that might hold his new warehouse agreement, and he has pointed to the right one. He wants to know what happens between his answer and the review itself.

He is using the contract-review skill in Anthropic's Small Business plugin, with Gmail connected through the Gmail connector. Once the user has confirmed which email holds the contract, the skill tells Claude to call the connector's `get_thread` tool. That tool fetches the full thread, meaning the whole email conversation. Claude is then told to locate the attachment within the thread and read it.

The order is fixed: `search_threads` finds candidate emails, the user confirms one, and only afterward does `get_thread` bring in the conversation containing the file. Tomasz's confirmation is the step that lets the fetch go ahead.